The Zoom plugin's iOS Video SDK lifecycle guide, part of a partner-built Claude plugin in Anthropic's knowledge-work-plugins repository, opens its operational sequence with two setup steps. First, the iOS app requests a token from its backend. Second, it initializes the Zoom Video SDK and attaches delegates, the objects that receive the SDK's callbacks. Both steps are finished before the third step, in which the app joins a session.